**Q: I've got a regex that pulls a confidence score out of the `thinking` field and routes tickets on it. Will it survive the move from Claude Opus 4.8 to Claude Fable 5.2?**

Move that logic elsewhere. On Claude Fable 5.2, code that parses the `thinking` field should treat it as display text only, so routing decisions shouldn't depend on what it contains. Ask for the score in the response itself and read it from the `text` blocks. If you still want people to read the model's reasoning, set `thinking.display` to `"summarized"`, which makes Claude Fable 5.2 return readable summaries of its thinking. Those summaries are display text as well.